**A bulk import of Claude Tag domain entries that stops early**

An import script may fail before it has created 500 entries of its own, because a Claude Tag Bundle's capacity of 500 also includes the allow and block entries that people added. Listing the Bundle's entries with `GET /domains`, which is paginated, shows what is already there. When no room is left, the Claude Tag API answers the next add request with `400` and `domain_limit_exceeded`. Claude Enterprise organizations are the only ones with access to this beta API.